For work on customer relationship management (CRM) records from Claude, three tool names refer to writing (`create-record`, `update-record`, `upsert-record`) and three refer to retrieval (`search-records`, `list-records`, `get-records-by-ids`). One more, `list-attribute-definitions`, refers to attribute definitions. These seven record and attribute tools belong to the Attio integration, whose Claude marketplace listing names each of them.